# Design note: measuring a baseline before programmatic tool calling

**Context.** Programmatic tool calling (PTC) lets Claude write code that calls tools inside the code execution environment, which avoids a round trip through the model for each call. The Claude Cookbook tutorial on PTC, published November 24, 2025, first measures an agent that uses traditional tool calling, so that a baseline exists. The code uses the Anthropic Python SDK and the model `claude-sonnet-4-6`.

**Shape of the baseline.** One function, `run_agent_without_ptc(user_message)`, holds the agent. It adds the user's message to the `messages` list, repeats the Claude API call inside `while True`, and chooses what to do from `response.stop_reason`.

**What gets measured.** A tool loop makes several requests, so the token total has to be accumulated. After each response the function adds that response's input and output tokens to `total_tokens`. It also increments a counter for API calls and takes elapsed time from `time.time()`.

```python
def run_agent_without_ptc(user_message):
    messages.append({"role": "user", "content": user_message})
    total_tokens = 0
    start_time = time.time()
    api_counter = 0
    while True:
        response = client.beta.messages.create(
            model=MODEL,
            max_tokens=4000,
            tools=tools,
            messages=messages,
            betas=["advanced-tool-use-2025-11-20"],
        )
        api_counter += 1
        total_tokens += response.usage.input_tokens + response.usage.output_tokens
        # branch on response.stop_reason
```

When the loop ends, the function computes `elapsed_time = time.time() - start_time` and returns five values: `final_response, messages, total_tokens, elapsed_time, api_counter`.

**Beta setting.** The baseline does not use PTC, yet its requests still enable the beta `advanced-tool-use-2025-11-20`. The tutorial switches it on by calling `client.beta.messages.create` and giving the name in a list through the `betas` argument.